Tomás consults for two clients. At the small design studio, which is on a Claude Team plan, Claude Cowork began opening web pages in a side panel without anyone changing a setting. At the insurer, which is on Enterprise, the same thing hadn't happened, and he wanted to know why.

Both observations match the defaults for the Cowork built-in browser, Claude's own browser inside the Claude Desktop app. On Team plans it is on by default as it rolls out. On Enterprise plans it is off by default at launch, and starting September 10, 2026, it turns on by default unless the organization has turned it off.

An Enterprise Owner or Primary Owner who wants it to stay unavailable should turn off the Built-in browser setting in Organization settings.